# When usage snapshots arrive on a session stream

A session in Claude Managed Agents (beta) accumulates a `usage` object: token counts, server tool use, active time and `list_cost`, which is consumption priced at public list rates. A client that is already reading the session stream receives these totals without asking for them. The carrier is the `session.usage` event, whose snapshot is cumulative and consists of `usage` and, for a session that has one, `budget`. The event is also stored in the event history, so a client that wasn't listening can read it afterward.

No clock drives the event. It is tied to idle transitions, and two moments produce it:

1. **The session is about to go idle.** One event is emitted immediately beforehand, and the stop reason makes no difference.
2. **A thread pauses at a session budget.** One event accompanies the pause.

A long stretch of work with no new snapshot is therefore normal. It also makes the event better suited to reporting what was consumed than to deciding when to halt an agent.

Halting is the job of the session budget, a hard dollar cap enforced at public list rates. The platform prices consumption continuously instead of waiting for a snapshot. After list cost reaches the cap, every thread is paused ahead of its next model request. An application that needs a spend limit should set this budget, not poll usage and stop the session itself. The budget's amount is given in cents, so `"500"` stands for $5.

Since the pre-idle snapshot arrives for any stop reason, its presence doesn't indicate that the work succeeded. Errors travel separately, as `session.error` events, and a stream consumer should watch for those too.